**Does sticky routing affect continue requests on message threads too?**

No. Sticky routing is the server-side fallback behavior on the Claude API that, for about an hour after a fallback, might send later create requests for the same conversation that include `fallbacks` straight to the fallback model. A continue request, the kind with `"thread": {"type": "continue", "previous_message_id": "<previous id>"}`, neither triggers that routing nor follows it. The routing starts from a fallback on a create request or on a request without `thread`.

There is also an account-level exception: when your organization or workspace uses zero data retention or customer-managed encryption keys, sticky routing doesn't apply at all. Message threads are currently in beta.